`resumeFromRunId` is the field that the Claude Security plugin's continue-scan recipe uses to resume a stopped scan in Claude Code. Claude repeats the scan's last `Workflow` call with the same `name` and `args` and adds:

```
resumeFromRunId: "<its Run ID>"
```

One case rules this out. If the notice of the stop said that safeguards stopped an agent, Claude makes no call and follows the recipe's "No way on" ending, which tells the user why the scan cannot continue.